# Decision Guide: Table, Pie or Line in a Strip Profile

Strip profiles are short, dense company profiles for investment banking pitch books. The fsi-strip-profile skill in Anthropic's anthropics/financial-services repository (investment-banking plugin) gives Claude rules and PptxGenJS examples for deciding how financial data appears on a slide.

**Can the numbers go in a sentence or an HTML table?** No. Financial data always goes into a native PptxGenJS table, made with `slide.addTable()`, or a native chart. The skill marks two things as incorrect: plain text such as `Note: FY2024 revenue growth +1.0%, Net Income $5.1B...`, and HTML tables that don't convert properly to PowerPoint.

**Are the numbers projections?** The instruction is to use Bear/Base/Bull case scenarios, laid out in structured tables.

**Is it a product mix?** The example is a pie chart that shows percentages and a legend, with slice colors supplied as hex codes in `chartColors`. Its values are sample data.

```javascript
slide.addChart(pptx.charts.PIE, [{
  name: 'Product Mix',
  labels: ['Footwear', 'Apparel', 'Equipment'],
  values: [68, 29, 3]
}], {
  x: 5.0, y: 4.1, w: 4.5, h: 3.0,  // Fits in bottom-right quadrant (4:3)
  showPercent: true, showLegend: true, legendPos: 'r',
  dataLabelFontSize: 10, legendFontSize: 10,
  chartColors: ['FF6B35', '2C2C2C', '4A4A4A'],
  title: 'Revenue Mix FY24', titleFontSize: 12, titleBold: true
});
```

**Is it a multi-year revenue trend on a subsequent slide?** The line chart example, intended for slides after the first, stretches across the full width of a 4:3 slide. It displays values, smooths the line, and uses 11pt labels under a 14pt bold title. These figures are also samples.

```javascript
slide.addChart(pptx.charts.LINE, [{
  name: 'Revenue ($B)',
  labels: ['FY21', 'FY22', 'FY23', 'FY24', 'FY25E'],
  values: [44.5, 46.7, 48.5, 51.4, 54.2]
}], {
  x: 0.3, y: 1.2, w: 9.4, h: 5.5,  // Full width for 4:3 slide
  chartColors: ['FF6B35'], showValue: true, lineSmooth: true,
  dataLabelFontSize: 11, catAxisLabelFontSize: 11, valAxisLabelFontSize: 11,
  title: 'Revenue Trend & Forecast', titleFontSize: 14, titleBold: true
});
```